**Claude just called my homemade tool-finding tool on the Claude API, and my code picked `create_invoice` as the match. What exactly do I send back? The full schema as text?**

Send a pointer, not the schema. A custom client-side tool search replies with a standard `tool_result` whose content array holds `tool_reference` blocks:

```json
{
  "type": "tool_result",
  "tool_use_id": "toolu_your_tool_id",
  "content": [{ "type": "tool_reference", "tool_name": "create_invoice" }]
}
```

Set `tool_use_id` to the ID of Claude's call to your search tool, and `tool_name` to the discovered tool's name. The API then expands the reference into the full definition for Claude.

That expansion depends on `create_invoice` having a definition in the request's top-level `tools` parameter, normally with `defer_loading: true`. Referencing a tool that isn't defined there produces a 400 error.